**Q: Our marketing lead keeps asking which HubSpot campaigns actually get credit for revenue. I've added the HubSpot Skills - Automations.app plugin from the Claude marketplace. Is there something in it for that kind of question?**

Yes, the skill to look at is `hubspot-campaign-attribution`. In the HubSpot Skills - Automations.app plugin, that skill audits HubSpot campaign attribution. Its audit covers sourced and influenced reporting, and it also covers the pipeline or revenue that is credited. A question about which campaigns receive credit for revenue falls within that scope. The listing describes it in one line: "Audit HubSpot campaign attribution, sourced and influenced reporting, and credited pipeline or revenue."